A developer inherits an unattended agent job at a wholesale flower distributor. Nobody types to the agent, yet it produces a report, and he wants to find where its instruction is written down.

In Claude Managed Agents (beta), the instruction is part of the deployment, the configured instance of an agent that runs autonomously. The deployment object's `initial_events` field is an array of events, and a user message is one such event:

```json
{
  "initial_events": [
    {
      "type": "user.message",
      "content": [
        {"type": "text", "text": "Compile yesterday's orders into report.md."}
      ]
    }
  ]
}
```

The event's `type` is `user.message`, and its `content` is an array holding a block of type `text`. He can read the field in a returned deployment object, such as the one that the Claude API's Pause Deployment endpoint sends back.